A bowling alley's TypeScript agent lets Claude post league scores in a desktop scoring program. Its shutdown routine disconnects from the screen first and tidies up afterward, and occasionally a click still in progress hits a dead connection.

The two steps are in the wrong order. The agent's driver subclasses `BetaAbstractComputerToolset20260801`, the computer toolset class that is in beta in the TypeScript and Python SDKs. When such a driver overrides `close()`, the parent's version goes first:

```typescript
override async close(): Promise<void> {
  await super.close();
  await this.display.close();
}
```

Awaiting `super.close()` at the top means no call is still using the desktop when the connection goes away. Only then does the driver release `this.display`, which is the developer's own wrapper around whatever controls the desktop, such as a VNC client or `xdotool`.